**Q: I keep seeing "Scholar Gateway" mentioned alongside Claude. What is it?**

Scholar Gateway is Wiley's integration for Claude, currently in Beta. It gives Claude authenticated access to the most relevant snippets of scientific research papers, which Claude can then use while helping with your research. Authenticated access means that it works through a Wiley subscription: individual users sign in with a Wiley account when they connect it.

The integration relies on Claude's ability to use remote connectors, so you set it up from Claude's connector settings. Individuals go to Settings > Connectors, and organization owners on Team and Enterprise plans go to Admin settings > Connectors. During the Beta, the content that it searches comes from Wiley only.